The `models` field of an entry returned by the Claude API's beta List Workspace Rate Limits endpoint is an array of the model names, aliases included, that the entry's limits apply to. It is `null` whenever `group.type` is something other than `"model_group"`. Because the array covers the models that the workspace has access to, two workspaces can show different lists.